### Where to report a bug and where to look up the package

**Question:** I think I've hit a bug in Anthropic's Go library for the Claude API, and I've got a small suggestion too. Who do I tell? Also, where's the package documentation so I can check I'm not misusing it?

**Answer:** Open an issue in the Anthropic Go SDK's GitHub repository, `github.com/anthropics/anthropic-sdk-go`. The issue tracker is at `https://github.com/anthropics/anthropic-sdk-go/issues`, and it takes questions and suggestions as well as bugs.

The Go package documentation lives at `https://pkg.go.dev/github.com/anthropics/anthropic-sdk-go/v2`. Note the difference between the two addresses: the package documentation URL ends in `/v2`, matching the module path of version 2, while the repository URL has no such suffix.